Claude for Excel is installed for personal use in three steps. First, open the listing named "Claude for Microsoft 365" on Microsoft AppSource. Second, select "Get it now" to install the add-in. Third, open Excel, activate the add-in, and sign in with your Claude account. The add-in is generally available to Pro, Max, Team, and Enterprise plans, and it requires a supported Excel version.